During monitoring, the developer of a car-rental chain's pickup assistant notices that a certain phrasing gets Claude to write on unrelated topics, and those replies reach the screen. The real repair means reworking the reply check, and the team can't schedule that work for months. She wonders whether logging a ticket is enough to keep the product's status.

The assistant was built as a non-promptable offering on Claude Platform, a classification that depends on limits the product enforces. Fixing gaps in the limit is one of the guardrails that keep those limits working. When a gap can't be fixed promptly, the offering should be treated as promptable. An open ticket leaves the gap in place, so she has two choices: close it promptly, or handle the assistant as promptable and meet what that classification requires. Anthropic's guide "Requirements for promptable and non-promptable offerings" lists those requirements.